**The `cma-server` namespace**

`cma-server` is the Kubernetes namespace that holds the server Deployment of self-hosted Claude Managed Agents. Within it, the Deployment carries the label `anthropic.com/role=server`. Selecting on that label lets you store the Deployment's name in a shell variable and print it:

```bash
server=$(kubectl -n cma-server get deployment -l anthropic.com/role=server -o jsonpath='{.items[*].metadata.name}')
echo "$server"
```

Empty output from `echo` is the cue to check that `kubectl` points to the right cluster.